Before a quarterly board meeting, the people director of a home-care provider has to answer several questions. Are staff more engaged than they were in spring? Has headcount on the staff platform grown? Which local groups stand out, and what did the last survey show?

The provider runs on Oneteam, and the reports and analytics features of Oneteam's Claude connector reach that data. Claude can query engagement metrics and user counts over time, per-community statistics, performance reviews and survey results. Communities are one of the units of an organisation's structure in Oneteam, alongside teams and function groups. The connector's tools include `get_analytics`, `get_performance_report` and `get_survey_report`.

She could ask in natural language for engagement and user counts over the quarter, statistics for each community, and the survey results. Every tool operates on one organisation she belongs to.